**We're dropping from Enterprise to a Team plan. What happens to our per-group Claude Code policies, and should I do anything first?**

Group configurations require an Enterprise plan. On a Team plan, Claude Code server-managed settings apply uniformly, so every user in the organization gets the same configuration. Prepare before you make the move, in this order. First, copy the settings that members need into your organization-wide configuration at `https://claude.ai/admin-settings/claude-code/managed-settings/org-wide`. Second, switch to organization-wide mode, using the banner at the top of **Organization settings > Claude Code > Managed settings**, which applies that configuration to everyone. An Owner or Primary Owner has to make these changes.